"It has been writing scripts for me all along, so what changed?" a lab technician asks after hearing about an October 2024 update to Claude.ai. Anthropic made the same observation when it introduced the analysis tool on October 24, 2024: Claude could always write code. The new part was that Claude could run that code, in JavaScript, within Claude.ai, to support all types of analysis tasks. Anthropic claimed that this changed the quality of the answers, which would be "not just well-reasoned" but "mathematically precise and reproducible." For the technician, the difference lay between receiving a script and receiving a result that Claude had computed by running one. Anthropic announced the tool's replacement by code execution on November 5, 2025.